A carpentry cut-list tool on Claude Haiku 5.5 has a "show your working" drawer that opens onto nothing. Thinking blocks arrive from the Claude API, but their text is blank.

This is the default, not a fault. `thinking.display` selects the text in thinking blocks, and it starts at `"omitted"` (empty) on these models:

- Claude Fable 5, 5.1, 5.2
- Claude Mythos Preview, 5, 5.1, 5.2
- Claude Opus 4.7, 4.8, 5, 5.5, 5.6
- Claude Sonnet 5, 5.5, 5.6
- Claude Haiku 5.5

Asking for summary text fills the drawer:

```json
{
  "model": "claude-haiku-5-5",
  "thinking": {"type": "adaptive", "display": "summarized"}
}
```

No beta header is needed, and billing doesn't change. The drawer should still handle the case where Claude skips thinking, because then no block exists whatever the value.